With a client arriving soon, a solo practitioner needs a quick reminder of recent conversations and cannot wait for a trawl through years of recordings. The `/pre-meeting` skill in Anthropic's Claude for Financial Advisors plugin suits this, because it defaults to "summary-first" for meeting notes.

By default, Claude pulls summaries for the last 1-2 meetings from the meeting-intelligence tool (for example Zocks) and does not dump every AI result for every meeting. A full extraction fan-out, meaning pulling results across more meetings, is treated as a deeper and slower pass. The skill tells Claude to ask the advisor before spending that extra latency, so the practitioner decides whether the longer look is worth the wait this time.